Picking out only the browser extension's cloud sessions and chats is not possible with Compliance API fields, since none identifies where the conversation took place. The workable method for a Claude Enterprise export is to collect all chats plus all remote sessions marked `cowork_remote`. Apparent duplicates should stay: one conversation may begin as a chat and carry on in a remote session, with unique content on each side. This is how to capture Claude in Chrome conversations that did not run locally.